A nurse who helps prepare charts has two worries about an AI tool: that it could take her job, and that nobody would notice if a stranger's page slipped into a patient's file.

Dr. Gary Walker of Banner MD Anderson Cancer Center spoke to both in Anthropic's case study of Banner Health. He called BannerWise, Banner's Claude-powered AI platform, a "workforce amplifier," a system that works with staff rather than replacing them. BannerWise also has built-in quality checks that catch inconsistencies humans would likely miss, such as records from a different patient inadvertently included in a file, or mismatched dates of birth. In one case the system flagged a date of birth discrepancy buried in documentation, which Walker described as "something that no human would ever catch."